# Terminal chat or browser console: two ways to follow a self-hosted Managed Agents session

A session on the self-hosted Claude Managed Agents Compose stack, a development setup, can be followed from the `ant` CLI or from the console on your server.

| | Terminal chat view | Console |
|---|---|---|
| Sign-in | Server API key | Single sign-on (SSO) |
| Extra setup | `ANTHROPIC_BASE_URL` and `ANTHROPIC_API_KEY` set for your server | Restart with the mock sign-in provider, port 8080 free |
| Opening a session | `ant beta:sessions connect "$SESSION_ID"` | **Sessions** in the sidebar, then the session |
| Sending messages | Yes | Yes |

**Choose the terminal for a first check.** The chat view connects by session ID, held here in the shell variable `SESSION_ID`, and needs an interactive terminal. Pressing Ctrl+C leaves the chat while the session goes on running, so you can exit and then look at the same session in a browser.

**Choose the console to watch progress on a page.** The session's page updates as the agent works, and you can message the agent from it. The console can also create agents and start sessions. Trying it is optional.

**Signing in to the console.** The console cannot be used without SSO, and the release's mock provider supplies it for a trial. With the stack restarted on that provider, use a browser on the same machine to open `http://127.0.0.1:8400/`, click **Continue with SSO**, and select **alice**, who is the demo administrator.

**The deciding condition is your data.** Anyone who reaches the mock provider gets an administrator's token. That includes sandbox containers on Docker Desktop and, under some Docker Engine releases before 28.3.3, machines on your network. If the data is not throwaway, stay with the terminal.